# Questions and answers: looking up Zoom Events scopes in the Zoom plugin

**Where does the Zoom plugin keep its list of classic OAuth scopes?**
The list is the file `skills/oauth/references/classic-scopes.md` inside `partner-built/zoom-plugin`, the Zoom plugin for Claude in Anthropic's knowledge-work-plugins GitHub repository. It names Zoom's scopes, which are permissions for an app, together with their associated APIs, and it cites developers.zoom.us/docs/integrations/oauth-scopes/ as its origin.

**What does the Zoom Events group include?**
Among other areas, it has entries for ticket types, speakers, sessions, reports, registrants, hubs, files and exhibitors.

**Does adding `:admin` to a scope name change the APIs that are listed?**
For sessions, speakers, reports, registrants, hubs and files, it does not. Each of those scopes appears once in plain form and once with the suffix, as `zoom_events_sessions:read` and `zoom_events_sessions:read:admin` do, and the two entries name the same APIs.

**Do the descriptions ever distinguish the two forms?**
The upload scopes do. `zoom_events_file:write` is described as "zoom events file upload", while `zoom_events_file:write:admin` is described as "zoom events file upload account level". Both still list the same three APIs: Upload events file, Upload events multipart files, and Initiate and complete the multipart file upload.

**Which scope covers a chat transcript report or a survey report?**
Both reports sit under `zoom_events_reports:read` and `zoom_events_reports:read:admin`. The full set has six APIs:

- Get chat transcripts report
- Get event survey report
- Get session attendance report
- Get event attendance (Live or Lobby) report
- Get event registrations report
- Get custom report